**`shared.anchor_task` in science lessons**

`shared.anchor_task` is a field of `differentiation.json`, the file written by the `k12-lesson-differentiation` skill in Anthropic's GitHub repository anthropics/k12-teacher-skills. The skill adapts an existing lesson into below, at and above proficiency-level versions. For science, its mapping fills this field with the lesson's anchoring phenomenon, which is the phenomenon that students work to make sense of during the lesson.

```
shared.anchor_task: the anchoring phenomenon
```

The teacher's lesson plan template also states the anchoring phenomenon, in one sentence, in its header.